**Why an OpenShell `/wait` call can return in about a second**

An agent waiting on a proposal chunk through `/v1/proposals/{chunk_id}/wait` can see approval in roughly 1 second. Two conditions produce that outcome in NVIDIA OpenShell (v0.1.2 policy advisor guide): auto-approval is on, and the gateway's prover, which checks each proposed change, reports nothing new. Any finding, or an approval mode that is `"manual"` or unset, sends the chunk to `pending` for a human reviewer instead. On the fast path the audit trail shows a `CONFIG:APPROVED` event with `auto=true`, `source=<mode>`, `prover_delta=empty` and `resolved_from=<gateway|sandbox>`, and the approving actor is recorded as `system:auto`.